**Letting Claude work with calendars, messages, and issues in Claude Desktop**

Reading your calendar, sending messages, creating issues, and otherwise working with your tools directly are things Claude can do in the Claude Desktop Code tab after the relevant service is connected. The connection is an MCP server that you set up through a graphical flow, and Claude can tell you which ones a session has if you ask. Desktop calls these MCP servers connectors.